"Give AI the context and goals it needs" is a section of AI Fluency for Scientists (beta) on Claude Academy. Its premise is that AIs tend to answer generically unless they have context about your work. It covers what an AI needs to know to be helpful and how to make that context persist between sessions. You finish with an AI that already knows your research, methods and goals, plus five experiments to try with it.